Organization Info is an endpoint of the Claude Platform Admin API that retrieves organization information. Anthropic added it on August 18, 2025, the same day that it released the Usage and Cost API. The two serve separate purposes: Organization Info returns information about the organization, while the Usage and Cost API lets administrators monitor usage and cost data.